**Q: How much faster did tagging get at Wedia after it added Claude, and did quality suffer for it?**

A: Anthropic's Wedia Group case study reports a 90% reduction in metadata generation time, which it also describes as time spent on metadata tagging. Wedia provides digital asset management (DAM) software, and metadata here means the captions and other descriptive attributes attached to client images. Quality moved in the same direction as speed: the case study says the accuracy and detail of image descriptions significantly increased after the Claude integration. It attaches no percentage to that gain in accuracy and detail, so the 90% figure refers to time only.